An Owner's connect token for a Claude Enterprise MCP tunnel is pasted at a shell prompt rather than written into `values.yaml`. First make a namespace dedicated to the install, then pipe the token to `kubectl` through standard input:

```bash
kubectl create namespace mcp-tunnel
(
  printf 'Connect token: '; read -rs TOKEN; echo
  [ -n "$TOKEN" ] && printf %s "$TOKEN" |
    kubectl -n mcp-tunnel create secret generic tunnel-connect \
      --from-file=connect-token=/dev/stdin
)
```

When `kubectl` responds with `secret/tunnel-connect created`, the token is stored under the key `connect-token` in a Secret called `tunnel-connect`.